A tester watching a streamed answer from Claude Opus 5.6 might report that the reasoning panel stays blank for a while and then fills in, although progress updates and the answer text stream normally. This is expected when the Claude API request sets the thinking `display` value to `"summarized"`. On that model and on Claude Sonnet 5.6, the silent stretch is the reasoning itself, and the summary follows it as `thinking_delta` events.